Anthropic caps how many buckets and workspaces you can use with Google Cloud Storage, so a plan to give each workspace its own Cloud Storage bucket begins with a conversation with your Anthropic account team. A bucket per workspace is supported on Claude Platform and on Claude Platform on AWS, and the choice for each workspace is made in the Claude Console. These terms cover customer-owned storage in Enterprise Frontier Safeguards (EFS, in beta).